A product manager wants a live activity feed in her research assistant: "Searching the web", "Running code", and so on. Her engineer, Kwame, only watches for `tool_use` blocks, so searches never show up in the feed.

The Claude Messages API reports calls to server tools (web search, web fetch, code execution and tool search) in a separate block type, `server_tool_use`. It has an `id`, a `caller`, an `input` map and a `name` that is one of seven values: `web_search`, `web_fetch`, `code_execution`, `bash_code_execution`, `text_editor_code_execution`, `tool_search_tool_regex` or `tool_search_tool_bm25`.

Kwame can map each name to a label. In Python, on the parsed JSON response:

```python
labels = {"web_search": "Searching the web", "web_fetch": "Reading a page",
          "code_execution": "Running code"}
for block in response["content"]:
    if block["type"] == "server_tool_use":
        print(labels.get(block["name"], block["name"]))
```